**Collect first, deserialize second**

With streaming turned on, Claude's schema-conforming JSON reaches a Java client spread over stream events. Structured outputs works this way too, on one condition: deserialization waits until the whole response has been gathered. In the Claude Java SDK, once the gathering is finished, a single call converts the assembled `Message` into a `StructuredMessage`, and the JSON is mapped onto the Java class automatically. The class that gathers the JSON strings is `MessageAccumulator`, and the converting call is `MessageAccumulator.message(Class<T>)`.